An operations manager at a small logistics firm has seen a developer run a Claude-powered mail client on his own machine. She asks whether he can put it on a server so that the whole dispatch team can log in.

The answer is no. The app is Anthropic's Email Agent Demo, a demonstration email client powered by Claude and the Claude Code SDK, and the home of the action-creator skill that builds one-click email actions. Its README says that it "is intended for local development only and should NOT be deployed to production or used at scale." The security warning gives the reasons. The demo stores email credentials in plain text environment variables, it has no authentication or multi-user support, and it is not designed for production security standards. It should run only locally, on a personal machine.